Five minutes is how long a prompt cache entry lives, and an entry that has expired cannot give a later request a hit. For a team generating article summaries from a shared cached prompt on Claude, long quiet stretches work against the cache. Keeping requests flowing steadily prevents entries from expiring, which makes hits more likely, though still best-effort, when prompt caching is paired with the Message Batches API.